A wedding-planning assistant changes its tools in two ways. It switches a predeclared guest-list tool on and off by name, and it creates a new tool whenever the couple signs a vendor. The developer assumes that two behaviors call for two opt-in flags.

On the Messages API, one flag is enough. Mid-conversation tool changes are in beta, and the `inline-tools-2026-09-15` header enables defining a tool by value in a `tool_addition` block as well as adding or removing tools by reference. There is no need to send `mid-conversation-tool-changes-2026-07-01` alongside it. In the Python SDK, `client.beta.messages.create` takes:

```python
betas=["inline-tools-2026-09-15"],
```

Platform support differs between the headers. `inline-tools-2026-09-15` works on the Claude API, Claude Platform on AWS, Claude Models on Google Cloud (Anthropic managed) and Microsoft Foundry. Amazon Bedrock and Claude Models on Google Cloud (Google managed) list only `mid-conversation-tool-changes-2026-07-01`.